**Q: I sent three files from my phone to my Claude Code session, and the message now contains `[1 of 3 attachments did not arrive]`. Was my whole message lost?**

Your message got through. With Remote Control, which connects the Claude app or claude.ai/code to a Claude Code session on your computer, Claude Code downloads attached files to the local machine and passes them to Claude as `@` file references. If a file attached from a phone or browser can't be downloaded, Claude still receives your message along with the files that did download.

Claude Code adds a note such as `[1 of 3 attachments did not arrive]` in place of whatever is missing. In your case, Claude has the text and two of the three files.